Adding or removing a trailing slash in one metadata URL is enough to break sign-ins for existing customers of a Claude connector. The sign-ins that stop are the Claude-issued kind in Enterprise Managed Auth (Team and Enterprise plans), where Claude signs the identity assertion JWT that your authorization server exchanges for an access token. The URL in question is the authorization server's own `issuer`, such as `https://auth.example.com`, so choose its exact form at the start and never edit it afterward.